Members may be allowed to give Claude access to their computer's files, apps and browser from the Claude mobile apps, Claude on the web or scheduled tasks. The Compliance API shows this among an organization's effective (currently enforced) settings as `computer_access_enabled`, matching the admin setting "Computer access". Continuing a Claude Code session that runs on a member's computer from claude.ai or the mobile app is a different feature, Remote Control, and its state is read from `claude_code_remote_control_enabled`.